**Q: Starting a new Claude integration on Amazon Bedrock (bedrock-runtime) and torn between InvokeModel and Converse. Our agent sometimes needs new operator instructions halfway through a chat. Does that affect the choice?**

It does: pick InvokeModel. The feature you want is mid-conversation system messages, where you append an entry with `role: "system"` to the Messages API `messages` array at the point where the new instruction starts to apply. The top-level `system` field stays unedited, so the cached prefix survives. On Amazon Bedrock (bedrock-runtime), this capability is available only through InvokeModel, and Converse does not offer it. Support is also limited to select models there, such as Claude Opus 5.6 and Claude Sonnet 5.6, so confirm that your model is supported.